A report of which URL paths each Claude Tag Bundle credential covers will have gaps if it relies only on the Claude Tag API (beta, Claude Enterprise organizations only). For credentials with `read_only` set to `true`, the paths are visible in claude.ai and not in the API. The response always gives `null` instead, which is `None` in Python and Rust, `nil` in Ruby and Go, and `Optional.empty()` in Java. The field affected is `path_prefixes`, named `pathPrefixes` in Java and PHP and `PathPrefixes` in C# and Go.